Kwame runs identity systems at a design agency. He recently set things up so employees get access to connected tools in Claude through the company login, and he wants to know how many have moved over and how many still use accounts they linked themselves.

Two fields of the beta Get Connector Usage endpoint, `GET /v1/organizations/analytics/connectors`, measure that. `managed_auth_distinct_user_count` counts distinct users whose use of the connector ran on Enterprise Managed Auth, an organization-managed credential provisioned through the organization's identity provider. The value is read from the token record each request used. Its companion, `individual_auth_distinct_user_count`, counts distinct users whose use ran on their own individual credential, connected through their own consent flow.

Both can be null, for example on days before 2026-07-01 or when managed-auth reporting is not enabled for the organization. Kwame needs a Claude Enterprise plan and a key with the `read:analytics` scope.